A reviewer who notices that Anthropic SDK for Go code lacks client-side validation, skips a runtime check of an API response, or omits a runtime type check of input already covered by the caller's types should stay silent, without proposing the check for robustness or as an idiom. A missing check is reportable when the value decides a security or permission question, or when a read into an error body that may not be an object would otherwise throw; fields read that way still pass through as-is. Things an application can do to its own credentials, telemetry or process also go unreported, per `REVIEW.md` in anthropics/anthropic-sdk-go.